Adding the code execution tool to a Claude API request does not by itself expose every custom tool to Claude's scripts; a tool defaults to direct calls. To make a particular tool available inside code execution for programmatic tool calling, its definition lists the code execution caller. The field that holds this setting is `allowed_callers`:

```json
{
  "name": "query_database",
  "description": "Execute a SQL query against the database",
  "input_schema": {
    "type": "object",
    "properties": { "sql": { "type": "string" } },
    "required": ["sql"]
  },
  "allowed_callers": ["code_execution_20260120"]
}
```

A client should still be ready to handle a direct `tool_use` for the tool.